**Q: Our agent's tool list keeps growing, and the definitions eat context before anyone has typed a word. Any way to shrink that on the Claude API?**

You can defer tool definitions with the tool search tool. It addresses this exact cost: the context consumed by the definitions themselves.

The cost exists because everything in a request counts toward the context window, and tool definitions are included alongside the system prompt and every message in `messages`. Each response reports what the request consumed in its `usage` field, and the token counting API can estimate a request before you send it, so you can measure the effect. Prompt caching won't recover that space, since cached tokens still occupy the window.